**Q: I assumed an AI-native startup opens Claude Code on day one and starts building the product. Isn't that what Anthropic's Founder's Playbook says?**

It isn't. In the guide's Idea stage, Claude Code, Anthropic's agentic coding environment, enters only once the founder has a validated hypothesis and a stress-tested solution concept. Even a founder who has been tinkering all along generates the official lightweight prototype at this point. The guide defines that prototype as "the minimum surface area needed to put your idea in front of a real human and get a genuine reaction." It is not yet a real-world product. It is a functional sample of the idea to use in customer and investor conversations.